A logistics firm drafts customs descriptions with the Claude API and wants them back sooner. The lead developer has a long list of ideas and an eval, but only a vague goal of "quicker without getting worse".

A measured latency search, which weighs many changes on that eval, replaces the vague goal with five decision rules, written down before anything is compared:

1. The wait being shortened and its percentile.
2. What clears the quality bar, with its number.
3. The cost limit per task.
4. What counts as a difference in seconds.
5. How a tie is settled.

She writes them after the baseline run, the current setup run twice side by side, because it supplies the noise figures the rules need. Fixing all five up front means none is chosen after seeing which candidate it favours.